**Q: There are a bunch of skills in my Claude account now and I honestly can't tell which ones came from our company's owner. Also, can I look inside one before I rely on it?**

Open Customize > Skills in Claude. Owner-provisioned skills, the ones an owner of your Team or Enterprise organization distributed to everyone, carry a visual indicator that sets them apart from other skill types. They're listed in the **Organization skills** section along with skills published to the organization. To look inside, click the skill. You can click any skill on that page to preview its contents and its description.